Should a rejected request kill the process? A campsite reservation assistant's developer answered yes everywhere, and one reply refused by an archived session took the whole client down.

The Python reference custom tool loop for Claude Managed Agents (beta namespace, Python 3.11+, `anthropic` 2.19.0+) answers by operation. It counts 4xx statuses other than 408, 409 and 429 as non-retryable. When `sessions.events.send` fails that way, it raises only for 401 and 403, and otherwise logs the refusal and drops the event, because a retry cannot change the answer:

```python
except APIError as error:
    status = getattr(error, "status_code", None) or 500
    if status in (401, 403):
        raise
    if status < 500 and status not in (408, 409, 429):
        print(f"Send refused, so dropping it: {error}")
        return
```

Reading is stricter. While streaming events, retrieving the session or listing history, the loop raises for every one of them:

```python
if 400 <= status < 500 and status not in (408, 409, 429):
    raise
```